A team lead at a logistics company keeps her team's review rules in a file at the top level of their repository. She wants to know whether the reviews that developers run on their own machines with Claude Code will respect those rules.

According to Anthropic's claude.com changelog entry of Nov 30, 2026, titled "Local code reviews in Claude Code now follow REVIEW.md", they do. Local code reviews in Claude Code now follow the review instructions that a team keeps in a file named REVIEW.md.

Two conditions define which file counts. It is the root REVIEW.md, meaning the one at the top level of the repository, and it is the version on the repository's default branch. For the team lead, the practical step is to make sure her rules are in REVIEW.md at the root of the default branch.